`client.beta().sessions().create` starts a Claude Managed Agents (beta) session in the Java SDK. It takes a `SessionCreateParams` object in which `.agent(...)` refers to an agent that already exists, `.environmentId(...)` gives the ID of an existing environment, and `.title(...)` labels the session. The variables `agent` and `environment` below hold the results of earlier `client.beta().agents().create` and `client.beta().environments().create` calls.

```java
var session = client.beta().sessions().create(SessionCreateParams.builder()
    .agent(agent.id())
    .environmentId(environment.id())
    .title("Quickstart session")
    .build());
System.out.println("Session ID: " + session.id());
```